Consider a workflow in which a developer sends many images along with written instructions and wants a written analysis in return. That pattern matches Claude Opus 5.6, whose inputs are text and images and whose only output is text. Vision-heavy work of this kind is one of the model's typical uses, alongside computer use, complex systems engineering, large-scale refactoring and multihour autonomous coding agents. An application that needs image output falls outside what Claude Opus 5.6 returns.